The Claude Android app works just like Claude on iOS and the web, Anthropic said when announcing it on July 16, 2024. One feature Anthropic listed is multi-platform support, meaning that users can pick up and continue conversations with Claude across the web, iOS and Android apps. A conversation begun on the web, for instance, can be resumed in the Android app.